**One of my engineers needs all their Claude sign-ins ended, including on the servers they reach through Claude Desktop, but they're staying with us. Do I have to remove them and add them back?**

There's no need to remove them. At claude.ai, go to **Organization settings > Members**, open the menu in that person's row and select **Sign out everywhere**. The action ends all of their sign-ins to your organization, including the Claude Code sign-ins on remote machines that Claude Desktop's SSH sessions use, and they stay a member.

Removing someone from the organization also ends their sign-ins, but that route is for offboarding. Shortening the organization's session length is no substitute either, because it caps new sign-ins and may leave an existing one at its full length.